To stretch usage further in Claude Cowork, a user should put work that belongs together into a single task and open a new conversation when moving to something unrelated. This matters because multi-step tasks consume more than quick questions. The advice covers accounts on the legacy setup, with separate **Chat** and **Cowork** choices in the message box. For a view of current usage, the place to go is claude.ai/settings/usage, reached in the app as **Settings > Usage**.